**Picking out the right token to revoke in claude.ai**

After a replacement, a Claude Enterprise MCP tunnel has both an old and a new connect token, the credential its tunnel clients read on starting. To tell which one to retire, match on the partial **Token** value on the tunnel's page in claude.ai, reached through **Organization settings > Tunnels**. This is a job for an Owner or Primary Owner, and it waits until all installs have left the old token. With the old token found, the action to choose is **Revoke**, located in its three-dot menu.